**Advertising deferred results from the server side**

A logistics firm's Model Context Protocol (MCP) server computes delivery routes that take several minutes. Marta, who runs it, has been emailing partner teams to say that the server can hand back a handle to poll, and she would prefer that clients learn this from the protocol.

The MCP Tasks extension of SEP-2663 (created 2026-04-27) gives servers a place for that. A task is a durable record of a request's progress that clients poll, and a server declares support for tasks in its response to `server/discover`:

```jsonc
{
  "result": {
    // Other response parameters...
    "capabilities": {
      "extensions": {
        "io.modelcontextprotocol/tasks": {},
      },
    },
  },
}
```

The value is an empty object because the proposal defines no settings for the extension. SEP-2663 is Final and preserved for history, so Marta should confirm details in the current MCP specification.